Running a Claude Managed Agents deployment at 9:00 on weekdays in Los Angeles time takes the cron expression `0 9 * * 1-5` and the timezone `America/Los_Angeles`:

```bash
curl https://api.anthropic.com/v1/deployments/$DEPLOYMENT_ID \
    -H 'Content-Type: application/json' \
    -H 'anthropic-version: 2026-10-21' \
    -H 'anthropic-beta: managed-agents-2026-04-01' \
    -H "Authorization: Bearer $ANTHROPIC_API_KEY" \
    -d '{"schedule": {"expression": "0 9 * * 1-5", "timezone": "America/Los_Angeles", "type": "cron"}}'
```

The schedule in the example response also reports `last_run_at` (`"2026-03-16T16:00:09Z"`) and an `upcoming_runs_at` array of timestamps. This request is the Claude API's beta Update Deployment endpoint.